**Q: Which ID fields come with each resource kind in `anthropic_rbac_role_permissions`?**

In this data source of the Anthropic Terraform provider (public beta), `items.resource` describes what a permission of an RBAC Role applies to, and its identifier fields vary by kind. All of them are read-only strings.

The `connector` kind has `connector_id`, the ID of the connector. The `connector_scope` kind has `connector_id` and `scope`, the OAuth scope that the permission names. For `connector_tool`, the fields are `connector_id` and `tool_name`, the published name of the connector tool. An `organization` resource has `organization_id`, which is a UUID. The remaining kind, `all_connectors`, has no fields.